The AI policy commitments section of the practice profile template in `ai-governance-legal`, Anthropic's AI Governance plugin, is extracted from the company's own AI policy. It lists prohibited uses, required safeguards, disclosure obligations to customers, employees or affected parties, approved vendors or tools, and prohibited vendors or tools. A note in the template says that if the policy changes, the user should re-run setup or edit this part of the profile.